**Decision guide: does the Flourish plugin for Claude fit the job?**

The Claude marketplace carries a plugin listed as "Flourish" (claude.com/marketplace/plugins/flourish-studio), also called the Flourish Connector. These questions compare common needs with what its listing states.

**Is the chart meant for an actual Flourish project?** The listing says that the connector makes Claude a chart-making assistant for real Flourish projects. The tagline reads "Turn data into interactive charts you can edit".

**Will the chart need changes later?** By the listing's account, the output is an interactive, editable chart and is neither a screenshot nor throwaway code.

**Who should make the last adjustments and publish?** The user keeps control of the final polish and of publishing, and does both in Flourish.

**Are branding or collaboration features required?** Check the plan. The listing offers the access, collaboration, branding and publishing features that the user's plan includes.

**Do the tools cover the task?** Ten are listed:

- `flourish_list_templates`
- `flourish_list_visualisations`
- `flourish_get_template_details`
- `flourish_get_visualisation_data`
- `flourish_get_visualisation_settings`
- `flourish_create_visualisation`
- `flourish_duplicate_visualisation`
- `flourish_update_visualisation_data_bindings`
- `flourish_update_visualisation_data`
- `flourish_update_visualisation_settings`

The verbs in those names are list, get, create, duplicate and update. None of the ten has "publish" in its name.